**One set of limits for every Claude app, right?**

My understanding is that the same connector infrastructure backs all the Claude apps, so I assumed my MCP server only has one size limit and one timeout to worry about.

**Answer:** The infrastructure is shared, but the limits differ between the hosted surfaces and Claude Code. Keep your MCP (Model Context Protocol) server's tool results and tool call durations within both sets:

| Limit | claude.ai and Claude Desktop | Claude Code |
| - | - | - |
| Maximum tool result size | About 150,000 characters | 25,000 tokens, configurable with `MAX_MCP_OUTPUT_TOKENS` |
| Tool call timeout | 240 seconds per tool call | Configurable with `MCP_TOOL_TIMEOUT` |

Check each tool against both columns if people will use your server in both places.